Budgets and timelines can be in place while modernization work is still immature. An organization may run yearly projects aimed at particular legacy systems, yet pick those systems for political reasons more than for business value, and keep the projects so siloed that every one reinvents the wheel. Anthropic's code modernization playbook assigns this situation to the Planned level, the second of four in its example maturity model.